**Minimal prompt caching example in Go**

*Shortest way to cache a system prompt with anthropic-sdk-go? And how long does it stay cached?*

Wrap the prompt in a one-element `[]anthropic.TextBlockParam` and set its `CacheControl` field with the helper `anthropic.NewCacheControlEphemeralParam()`. The helper applies the default TTL (time to live, meaning how long the cache entry lasts), which is 5 minutes. A full Claude API request looks like this:

```go
params := anthropic.MessageNewParams{
    Model:     "claude-opus-5-6",
    MaxTokens: 16000,
    System: []anthropic.TextBlockParam{{
        Text:         longSystemPrompt,
        CacheControl: anthropic.NewCacheControlEphemeralParam(), // default 5m TTL
    }},
    Messages: []anthropic.MessageParam{
        anthropic.NewUserMessage(anthropic.NewTextBlock("What is the capital of France?")),
    },
}
```

Pass `params` to `client.Messages.New` as usual. The helper call takes no TTL argument in this pattern.